`anthropic-java` is the Maven artifact for the Anthropic Java SDK, the library that Java applications use to call the Claude API. It is published under the group `com.anthropic`, and the dependency below pins version 3.24.0. Declaring this block in a Maven project installs the SDK.

```xml
<dependency>
    <groupId>com.anthropic</groupId>
    <artifactId>anthropic-java</artifactId>
    <version>3.24.0</version>
</dependency>
```